**Returning only the relevant fields in a tool result**

Several tools of a Claude API agent may read from the same wide data row, and returning the full row from each one sends Claude fields that the call did not ask about. A scoped payload avoids this: list the columns a tool needs in a tuple, then serialize only those keys. The Claude Cookbook's Cost Optimization guide applies the pattern in Python with the tuples `_CLAIM_COLS`, `_POLICY_COLS`, `_HIST_COLS` and `_FRAUD_COLS`.

```python
cols = (  # the columns in _HIST_COLS
    "policyholder_id",
    "prior_claims_12mo",
    "prior_claims_5yr",
    "tenure_years",
    "on_watch_list",
)
# row is one wide claims record as a dict
payload = json.dumps({k: row.get(k, "") for k in cols})
```